`YUVRawDataI420` is the Zoom Video SDK class that carries a raw I420 video frame, and it exposes the frame's three planes through separate getters. `GetYBuffer()` returns the Y plane (luminance), while `GetUBuffer()` and `GetVBuffer()` return the U and V planes (chrominance); all three return `char*`. `GetBufferLen()` returns the total buffer size as an `unsigned int`. The Zoom plugin in anthropics/knowledge-work-plugins lists these methods in its Windows raw capture example.

```cpp
char* yBuffer = data->GetYBuffer();
char* uBuffer = data->GetUBuffer();
char* vBuffer = data->GetVBuffer();
```